A developer building a spreadsheet-auditing agent has the company's in-cluster agent server forwarded to port 8400 on a laptop. The next question is how to make command-line calls go there, and which key to present.

With self-hosted Claude Managed Agents on Kubernetes, two environment variables point the `ant` CLI at the forwarded port. Set them in a second terminal while the port-forward keeps running in the first:

```bash
export ANTHROPIC_BASE_URL=http://127.0.0.1:8400
export ANTHROPIC_API_KEY=$(kubectl -n cma-server get secret cma-server-keys -o jsonpath='{.data.CMA_SERVER__API_KEY}' | base64 -d)
```

`ANTHROPIC_API_KEY` here holds the server API key, read from the field `CMA_SERVER__API_KEY` of the `cma-server-keys` Secret and decoded with `base64 -d`. It is separate from the Claude API key that the server uses for model calls, which lives in `cma-server-upstream`. These names apply to a new install; a server values file with `earlierNames: true` uses others.